**My understanding is that with Zoom raw video on Windows you have to choose the resolution first and subscribe to the stream second. Correct?**

Correct. The Windows raw video capture guide in the partner-built Zoom plugin (Anthropic's knowledge-work-plugins repository) states that resolution has to be set before subscribing. Its example picks 720P on `videoHelper`, the `IZoomSDKVideoSource*` produced by `createRenderer()`:

```cpp
videoHelper->setRawDataResolution(ZoomSDKResolution_720P);
err = videoHelper->subscribe(userId, RAW_DATA_TYPE_VIDEO);
```

Five resolutions are listed for the Zoom Windows Meeting SDK: 90P, 180P, 360P, 720P and 1080P. The guide describes the choice as a tradeoff, since a higher setting improves picture quality while costing more CPU and more bandwidth.